**Code review notes: retry handling in a Claude app eval runner**

The change under review is an eval runner, a script that runs a Claude-powered app on test cases and grades each output. It retries failed API calls immediately with no limit, re-runs failed cases and keeps whichever attempt scored best, writes a zero for anything that still fails, and sums cost from scored rows only.

**Immediate retries.** A zero-delay loop multiplies cost invisibly once the account is rate limited, and a single transient 429 can end up tearing down the whole batch. On 429 or overloaded errors, please back off with jitter (a randomized delay), cap the attempts, and store the retry count with the attempt. Attempts run versus attempts scored should be readable from the data, not only from the bill.

**Keeping the best attempt.** A runner that can re-run failed cases needs explicit case-retry semantics: a stated rule for whose grade, transcript and usage land in the results. The recommended default is strict scoring per attempt, under which a case that passed only on retry is a fail. Anything looser should be the eval owner's deliberate choice. Every attempt counts in cost.

**Bare zeros.** Label each failed attempt as a refusal, harness-or-serving error, timeout, or genuine failure. These need different handling and look identical as scores.

**Where failures are stored.** A refusal is a graded outcome, so its class goes in `grade` or the row's `meta`. Harness failures can go in the `errors.jsonl` sidecar and must stay out of the `(case, rep)` slot (one repetition of one case) in `results.jsonl`, or resume will skip them permanently.

**Cost total.** Error rows should carry `model` and `usage` when the call completed, and that billed-but-failed usage belongs in the total.